**`--setting-sources` in Claude Code agent teams**

The `--setting-sources` flag restricts the list of settings sources that a Claude Code session loads from. If you start the lead of an agent team with it, the teammates load from the same restricted list. Before Claude Code v2.1.281, split-pane teammates, which have their own pane, loaded every settings source. Agent teams are experimental and stay disabled until `CLAUDE_CODE_EXPERIMENTAL_AGENT_TEAMS=1` is set in settings.json or the environment.